Most companies have at least one application that offers only windows and buttons. Ordinary tools defined for Claude in the Messages API can't reach such an app, because there is nothing for them to call. The feature that fills this gap is computer use. Instead of calling a programmatic interface, Claude studies screenshots of the desktop and chooses where to click and what text to enter, much as a human operator of the software would.